**Groups, Members or Both: which do I pick when syncing?**

*I'm pulling our identity provider's groups into Claude Enterprise so I can use them with custom roles. "Both" seems the most thorough choice, right?*

Choose Groups only. Syncing Members can affect provisioning and member access, which you don't want when the goal is just to bring groups in. The procedure: go to Organization settings > Groups, click "Check for updates" in the SCIM sync section, and select Groups at the prompt. Your IdP groups then appear in the list as SCIM-sourced groups, and you assign them to custom roles just like manually created groups. SCIM-synced groups aren't supported if your organization uses Invite only or JIT provisioning; those modes allow only manually created groups for role-based access.